# Code review: a Python driver for Claude's computer toolset

The change adds methods to `MyDesktop`, a subclass of `BetaAbstractComputerToolset20260801`, the beta computer use class in the Claude Python SDK. `self.display` is the team's wrapper around the desktop.

```python
def cursor_position(
    self, context: BetaToolsetCallContext, input: BetaComputerCursorPositionInput
) -> BetaComputerCursorPositionResult:
    x, y = self.display.cursor()
    return BetaComputerCursorPositionResult(x=x, y=y)

def left_click(
    self, context: BetaToolsetCallContext, input: BetaComputerLeftClickInput
) -> None:
    x, y = input.coordinate
    self.display.click([x, y], None)

def key(self, context: BetaToolsetCallContext, input: BetaComputerKeyInput) -> None:
    self.display.press(input.text, input.repeat)

def close(self) -> None:
    self.display.close()
    super().close()
```

**`cursor_position` is correct.** It takes `context` and a typed `input` from `anthropic.types.beta`, and it returns the right result class. Its companion `screenshot` should return `BetaScreenshotResult(data=data, media_type="image/png")` with base64 data, since coordinates refer to pixels in that image.

**`left_click` has two bugs.** `input.coordinate` can be `None`, meaning a click at the cursor, and the unpacking breaks on that. The method also discards `input.text`, the modifier to hold, such as `"shift"`. Use `self.display.click(input.coordinate, input.text)`. Returning nothing is right, because the result reads "Clicked."

**`key` must handle a missing repeat.** Write `input.repeat or 1`.

**`close` is in the wrong order.** Call `super().close()` first so that no call is using the desktop when it shuts.

**Exceptions escape.** The SDK doesn't hide local paths in error text or returned text, and Claude reads up to 4,096 characters of each. Catch failures and raise `ToolError` with your own message.

**Calling code.** Open the driver as a context manager with `with MyDesktop(display, confirm=...) as desktop:`. Pass `tools=[desktop]` to `client.beta.messages.tool_runner` along with `model="claude-opus-5-6"`, `max_tokens=1024`, and the messages, then iterate with `for message in runner:`.